**`Server rejected the Authorization header minted by the configured headersHelper`**

Claude Code reports this error for a Model Context Protocol (MCP) server whose `headersHelper`, a configured command that supplies headers, provides the `Authorization` header. The server answered the connection with HTTP 401 or 403, so Claude Code reports the connection as failed. There is no OAuth fallback for such a server.

```text
Server rejected the Authorization header minted by the configured headersHelper (HTTP 401). Check that the helper command returns a valid credential for this MCP endpoint — OAuth fallback is disabled when the helper supplies Authorization.
```